**Work item secret and environment key, side by side**

The work item `secret` and the environment key are the two credentials involved in a per-session self-hosted sandbox for Claude Managed Agents (beta, header `managed-agents-2026-04-01`).

| Credential | Reach | Where it goes |
| --- | --- | --- |
| Work item `secret` | Issued by Anthropic for one session | Only the sandbox serving that session |
| Environment key | Every session in the environment | Kept out of the sandbox |

Placement matters because commands that the agent runs can read the environment variables of the worker, the process that runs the session. The secret should also never be written to logs.